**The Engineering plugin is optional for an on-call handoff**

The Engineering plugin for Claude Cowork is a helpful but optional part of writing an on-call handoff brief, the summary of a shift for the next on-call engineer. It ships with `/standup` and other incident-and-ops skills that serve as a starting point, already structured to summarize a shift from the alert stream. If an admin manages plugins and this one is not available yet, skip it: the handoff prompt works without the plugin.